**Custom tools that return `search_result` blocks**

A custom tool in the Claude API can answer Claude's call with `search_result` blocks, each holding text plus a source and title for citation. This tool-based method fits real-time searches and dynamic RAG (Retrieval-Augmented Generation) applications, where retrieval happens at the time of the tool call. A tool such as `search_knowledge_base` receives a query, runs it and sends the hits back inside a `tool_result`. It should limit its output to the most relevant results, because returning too much content can overflow the context.